**Checking a new model for async tool support from code**

*My service lets people choose the Claude model, including ones released after I ship. I'd rather not hardcode a list. Can I find out ahead of time whether a model can take a delayed tool result?*

On the Claude API, you can ask the Models API. Read the model's `capabilities.async_tools.supported` value before you send the Messages API request. Async tools is the feature that lets you answer a call with `status: "running"` and send the real outcome later, and this value tells you whether the model supports it. Use the check for any newly released model. It matters because on a model older than Claude Opus 4.8, a request with the wait tool, a running result or a late result returns a 400 error.